**Q: Doesn't every user message I send through the TypeScript Agent SDK make Claude reply? I want to slip some context into the conversation without starting a turn.**

Not every one has to. Version 0.2.110 of the Claude Agent SDK for TypeScript added an optional `shouldQuery` field to `SDKUserMessage`, the type for user messages you send. Set it to `false` and the message is appended without triggering an assistant turn:

```ts
shouldQuery: false
```

The same release fixed a related bug: `shouldQuery: false` messages had been incorrectly triggering auto-title generation, prompt suggestions and `UserPromptSubmit` hooks. From 0.2.110 they no longer set those off, so don't rely on a `UserPromptSubmit` hook to catch such messages.